An office-supply reorder helper ran fine as a side project, showing short progress lines while Claude reasoned. After its author moved it to his employer's Claude organization, which is HIPAA-enabled, every call returned a 400 error. He had read that the feature was eligible for zero data retention and assumed that settled the matter.

The two eligibilities are separate. Thinking titles, the beta Messages API status lines requested with `thinking.display` set to `"titles"`, are eligible for zero data retention, with restrictions that apply to Covered Models. They are not eligible for HIPAA readiness. In a HIPAA-enabled organization, any request that sends the `thinking-display-titles-2026-12-01` header returns a 400 error.

The header itself triggers the error, so changing `display` alone won't help. The fix has two parts: omit the header, and use a display value other than `"titles"`.